**Handover note: who requests what for our MCP tunnels**

To the colleague taking over this work: two groups want Claude to use the same private Model Context Protocol (MCP) server, and each has asked for an MCP tunnel, the feature that gives Claude a path to a server inside our network. Their requests can't be merged, because tunnels are arranged product by product.

**Group one: the developers.** They are building an agent with Managed Agents and a smaller app on the Messages API. Apps and agents of that kind fall under Claude Platform, where MCP tunnels are in research preview. A developer on that team needs to request access to the research preview.

**Group two: the operations staff.** They write no code against the API. They are members of our organization who work in claude.ai, so the version that serves them is MCP tunnels in Claude Enterprise. Access there comes from asking our Anthropic account team.

**Why there are two tasks.** You choose the product where the server will be used and set up a tunnel for it. Since we want this server in Claude Platform and in Claude Enterprise, we need access in each product and a tunnel in each. Finishing one side leaves the other still to do.

**Open items**

- Developers: request access to the Claude Platform research preview, then set up the Claude Platform tunnel.
- Administrator: ask the Anthropic account team for Claude Enterprise access, then set up the Claude Enterprise tunnel.

Should either group withdraw, drop its item and keep the tunnel for the product that remains.